Someone who has connected their athenahealth medical record to Claude can later change what Claude may see, or withdraw the permission entirely, whenever they choose. The original choice of which information Claude can reach also belongs to that person. These controls are described in the Claude marketplace listing for athenahealth (beta), which makes the link through the athenaPatient MCP connector.